**If I recreate my Claude Platform on AWS workspace in another AWS region, does model inference move with it?**

No. The AWS region that a workspace is bound to does not pin where model inference runs, so changing it is the wrong tool for that goal. The region controls two things: which gateway endpoint you call, and where AWS-side resources (IAM, CloudTrail, billing) are scoped.

Inference location has its own setting. Set `inference_geo` on each request, or configure a workspace default with `default_inference_geo`. The geographies are US, which keeps inference within US data centers at a 1.1x pricing multiplier, and Global, at standard pricing. The `inference_geo` parameter works on Claude 4.6 and later models, and earlier models return a 400 error for it.